`ToParam()` is a method on `Message`, the response type of the Claude Go SDK's Messages API call. A single invocation yields a `MessageParam`, the type stored in the conversation history. A manual tool-use loop, where your code runs the tools, uses it right after each response arrives, so Claude's turn is recorded before any of its tool calls are processed.

```go
// resp is the Message returned by client.Messages.New
messages = append(messages, resp.ToParam())
// tool calls are handled only after this line
```